`runRenderingContext` and `closeRenderingContext` are the Zoom Apps SDK methods that begin and end Layers API camera mode, in which a Zoom App overlays graphics on the user's own camera feed. Passing `{ view: 'camera' }` to the first one starts the mode, and the second one, called without arguments, exits it. Both calls are awaited in the camera mode guide of the Zoom plugin in Anthropic's knowledge-work-plugins repository.

```javascript
// Start camera mode
await zoomSdk.runRenderingContext({ view: 'camera' });

// Exit camera mode
await zoomSdk.closeRenderingContext();
```